A support lead at a software company keeps a busy Slack channel where engineers, account managers and an AI assistant all post. She wants to know whether the assistant considers the wider conversation before it speaks, or whether it reacts to one line at a time.

Her answer is in Anthropic's Claude changelog entry of August 13, 2026. That entry announced a beta update to Claude Tag, which works in Slack: Claude Tag now reads the whole channel before it decides whether to jump in and reply. The changelog's own phrasing is "Claude Tag reads the room before it jumps in."

Two conditions apply to her. The entry lists Team and Enterprise as the account types for the update, so she should check that her company is on one of those. It is also labeled beta.